A validation rule in a subtitle-editing tool's deployment script rejects any model name that ends in eight digits, because its author took such suffixes for typing mistakes. The tool relies on Claude returning caption data in a fixed JSON shape.

That shape comes from structured outputs, the stable Claude Platform feature that makes Claude's response follow a JSON schema sent with the request. Two of the models that support it are listed under IDs with a date at the end: `claude-haiku-4-5-20251001` and `claude-opus-4-5-20251101`. The rule would block both, so the developer allows them explicitly and passes the full string as `model` in the Python SDK's `client.messages.parse` call. The other supported IDs, such as `claude-opus-4-6` and `claude-haiku-5-5`, are listed without a date.